Rashid, a QA engineer, records a line whenever Claude Code wraps up a turn. He also wants to tell normal finishes apart from turns that ended in an error or that were cut short.

Claude Code has three hook events for the end of a turn, and a hook is a command that runs when its event fires. `Stop` fires when Claude finishes responding, `StopFailure` when the turn ends due to an API error, and `Interrupt` when an interrupt ends the main conversation's turn. Rashid gives each one its own log line in his settings file:

```json
{
  "hooks": {
    "Stop": [
      { "hooks": [{ "type": "command", "command": "echo finished >> ~/turns.log" }] }
    ],
    "StopFailure": [
      { "hooks": [{ "type": "command", "command": "echo api-error >> ~/turns.log" }] }
    ],
    "Interrupt": [
      { "hooks": [{ "type": "command", "command": "echo interrupted >> ~/turns.log" }] }
    ]
  }
}
```